The author of a published add-on to the Model Context Protocol (MCP) dislikes a field name he chose early on. He plans to rename it, add a required field, and release the result under the same name, although other teams already implement the old version.

SEP-2133, created on 2025-01-21, forbids this for MCP extensions: breaking changes MUST use a new extension identifier, for example `io.modelcontextprotocol/oauth-client-credentials-v2`. A breaking change is any modification that would cause existing compliant implementations to fail or behave incorrectly, including:

- removing or renaming fields
- changing field types
- altering the semantics of existing behavior
- adding new required fields

Both of his planned edits are on that list, so the revised extension needs a new identifier. SEP-2133 records the design as accepted; the current MCP specification and its changelog hold the authoritative requirements.